**Threat model: who can talk the server into allowing a call?**

Consider a product that forwards messages from anonymous visitors into a Claude Managed Agents (beta) session whose tools use the `auto` permission policy. Under `auto`, the server decides whether each tool call is allowed, denied, or held for approval, and your intent is part of what it considers. Three channels deserve attention.

**Channel 1: `user.message` events.** Whatever you post in these events is treated as your intent, and it can turn a call the server would have denied into an allowed one. Visitor text that you relay this way carries the same weight, even though you did not write it. Some calls are evaluated as high-risk regardless of who asks, but that covers only some calls. *Mitigation:* put `always_ask` on each tool that you would not let that visitor run unreviewed.

**Channel 2: other session content.** Tool results, fetched webpages, MCP server responses, and messages passed between session threads are not counted as intent. They are still readable by the server as part of the session, so their content can sway a later decision.

**Channel 3: false evidence for a condition.** Suppose a `user.message` says to publish the page only once the link check passes. A tool result can serve as evidence that this condition has been met. If that result falsely reports success, the server may allow the publishing call.

**Residual risk.** The `auto` policy involves no human checkpoint. An allowed call runs without any person looking at it, and its effects may be impossible to undo. For any tool whose calls a person has to review beforehand, configure:

```json
{"type": "always_ask"}
```

as that tool's `permission_policy`.